**Naive RAG with Claude: the baseline pipeline**

Retrieval augmented generation (RAG) supplies Claude with passages from your own documents so that it can answer questions about material specific to your business. The Claude Cookbook's RAG guide, published July 2, 2024 and written in Python, begins with a bare-bones version that many in the industry call "Naive RAG". It has three steps:

1. Split the documents into chunks by heading, so that a chunk holds only the content of one subheading.
2. Embed each document.
3. Retrieve documents by cosine similarity in order to answer the query.

An embedding is a vector of numbers that represents a text, and a vector database stores those vectors for search. The guide gets its embeddings from Voyage AI. A custom class named `VectorDB` creates a `voyageai.Client`, takes the key from the `VOYAGE_API_KEY` environment variable when none is passed, and sends texts to the `voyage-2` model 128 at a time. This database lives in memory, which serves the example. For a production application, the guide notes that you may want a hosted solution.

Retrieval in this first level is one short function. It asks the database for up to three chunks and joins their text into a single context string for Claude:

```python
def retrieve_base(query, db):
    results = db.search(query, k=3)
    context = ""
    for result in results:
        chunk = result["metadata"]
        context += f"\n{chunk['text']}\n"
    return results, context
```

Retrieval and answering are distinct stages, and the guide measures them that way. It calls it critical to evaluate the retrieval system and the end-to-end system separately.